**A background command started by one of my Claude Code subagents used to die after an hour. Has that been fixed? We've also had our self-hosted runner kill sessions that were just waiting for someone to reply.**

Claude Code 2.1.260 dealt with both. It removed the one-hour time limit on background commands launched by subagents. Such commands run until they exit or are stopped, which matches how the main session behaves.

For the self-hosted runner, 2.1.260 changed what `--kill-session-after-min` does to a session that is only waiting on its user. Previously the session was killed and a failure was reported. The runner now releases it instead: the session is paused and can resume on the next message.